**Making Claude faster and cheaper by reusing earlier work**

A developer who calls Claude on Amazon Bedrock and wants quicker replies at lower cost can look at how much of each request repeats an earlier one. The computation spent on that repeated text can be carried over from one request to the next instead of being performed again. The feature that reuses this earlier work, cutting both response time and text generation cost, is called prompt caching.